Forty places in a garden-design app's Python codebase call Claude, and each is wrapped in a copied block that checks for a declined request and tries another model. The developer wants that logic to live in one spot.

SDK middleware is the mechanism for this. It runs your own code before the SDK sends each request and after the response arrives. Client-side fallback, which is in beta, is built as such middleware: registered once on the client, it covers each call to the beta Messages methods and resends a refused request to the next listed model.

```python
from anthropic import Anthropic, BetaRefusalFallbackMiddleware

client = Anthropic(
    middleware=[BetaRefusalFallbackMiddleware([{"model": "claude-opus-4-8"}])],
)
response = client.beta.messages.create(
    model="claude-opus-5-5",
    max_tokens=1024,
    messages=[{"role": "user", "content": "Plan a shady border."}],
)
```

If every model declines, the call returns the last refusal rather than an error.